A freelance developer named Tomás builds support assistants for online shops. Each client project involves several pieces that belong together, and he would like one written description of all of them, along with a chance to check what will happen before he agrees to it.

The `ant apply` command handles this. It was added in version 1.30.0 of the ant CLI, a command-line tool, and Anthropic announced it on September 3, 2026. The workflow has three steps:

1. Describe the resources in files in the repository. Five kinds are covered: agents, environments, skills, memory stores, and deployments.
2. Run the command:

```
ant apply
```

3. Approve the plan that the command prints.

The files give Tomás his written description, and the printed plan gives him something to read before he approves it.